Omitting `role: "system"` messages is a per-request adjustment for a harness that routes one Claude API conversation across several models. When the target model rejects system messages placed mid-conversation, the harness leaves them out of that model's requests and no others. Any instructions that still apply move into that model's top-level `system`, and any tools still in force move into its top-level `tools`. The saved history keeps the messages. Once the route reaches a model that accepts them, the harness sends the full history again, system messages included.